After a music-festival chatbot's season ends, its lone developer wants to retire the workspace it used on Claude Platform on AWS. She starts drafting a script for what is a one-time job, believing code is the only way to do it.

Workspaces on Claude Platform on AWS can be created, updated, or archived in three places: through the Admin API, in the AWS Console, or in the Claude Console. The Claude Console route requires the Admin role, and opening the Claude Console requires the `aws-external-anthropic:AssumeConsole` IAM action.

For a single archive, either console removes the need for a script. If she lacks the Admin role in the Claude Console, the AWS Console and the Admin API are the other routes. The Admin API suits repeated work, such as a CI/CD role that is allowed `CreateWorkspace`, `UpdateWorkspace` and `ArchiveWorkspace` and sets up a new workspace each season.